One user and one organization: that is the scope of each connection when researchers link Claude to Strand AI to predict spatial proteomics from H&E histology slides. The binding of a connection to its Strand AI user and organization is handled by OAuth, the mechanism that the Strand AI connector for Claude relies on.